**When a vendor swaps its login provider**

Ingrid maintains an internal agent that connects to a vendor's Model Context Protocol (MCP) server. She saves the client ID and secret in a file indexed by the vendor's server address. One morning the vendor moves to a new identity provider at the same address, and her agent presents the old credentials to the new provider.

The 2026-07-28 revision of the MCP specification clarified that client credentials are bound to the authorization server that issued them (SEP-2352). MCP clients:

- MUST key persisted credentials by the issuer identifier, the value that identifies the authorization server;
- MUST NOT reuse them with a different authorization server;
- MUST re-register when the authorization server changes.

Ingrid re-indexes her file by issuer identifier. When the vendor's issuer has no entry, the agent registers again instead of sending the old credentials.